**"Add balance diff for native asset on a specific wallet" in tres-settings-management**

The tres-settings-management skill of the TRES Finance plugin for Claude Code includes this workflow for setting up a balance rollup, meaning balance-diff-based activity tracking, on one wallet. It tells Claude to resolve the wallet's `id` with `internalAccount(identifier: "0x...")`, read the wallet's current `platformSettings`, show the planned rollup and ask for approval. After approval, the skill's Ethereum example executes:

```graphql
setPlatformSettings(platform: ETHEREUM, internalAccountId: {id}, balanceRollupSettings: {assetIdentifiers: ["native"], interval: DAILY})
```

Here `"native"` stands for the chain's native asset.